**How do I unlink a Linked billing customer from Python, without the Console?**

With Claude Platform OAuth (beta), POST JSON to `https://auth.claude.com/v1/oauth/revoke`, carrying your app's client authentication and the `connection_id` you stored at link time. The client assertion is a JWT for your app's **Expected audience**. `httpx2` ships with the Anthropic Python SDK.

```python
import os
from pathlib import Path

import httpx2

assertion_jwt = Path(os.environ["CLIENT_ASSERTION_FILE"]).read_text().strip()

response = httpx2.post(
    "https://auth.claude.com/v1/oauth/revoke",
    json={
        "connection_id": "ocon_01HV9Z",
        "client_id": "clid_01ABcDeFgHiJkLmNoPqRsTuV",
        "client_assertion_type": "urn:ietf:params:oauth:client-assertion-type:jwt-bearer",
        "client_assertion": assertion_jwt,
    },
    timeout=10,
)
if not response.is_success:
    raise RuntimeError(f"Revoke failed: {response.status_code} {response.text}")

print(response.json()["revoked_connection_ids"])
```

Replace the two IDs with your customer's connection ID and your app's client ID.